On deadline, a reporter named Colette has a long court filing as a PDF and wants the text of just the first five pages from her terminal, without writing any Python.

The research-agent demo's `pdf` skill, in the GitHub repository anthropics/claude-agent-sdk-demos, shows pdftotext for this. It is a command-line tool that comes with poppler-utils. Given an input PDF and an output file, it extracts the text. Adding `-layout` preserves the layout. The flags `-f` and `-l` limit extraction to a page range, so `-f 1 -l 5` covers pages 1-5.

```bash
# Extract text
pdftotext input.pdf output.txt

# Extract text preserving layout
pdftotext -layout input.pdf output.txt

# Extract specific pages
pdftotext -f 1 -l 5 input.pdf output.txt  # Pages 1-5
```

The third command is the one Colette needs.